**Q: Simplest "ask Claude a question" call in TypeScript?**

Use `client.messages.create` from the Claude API TypeScript SDK, `@anthropic-ai/sdk`, and await the result:

```typescript
import Anthropic from "@anthropic-ai/sdk";

const client = new Anthropic();

const response = await client.messages.create({
  model: "claude-opus-5-6",
  max_tokens: 16000,
  messages: [{ role: "user", content: "What is the capital of France?" }],
});
```

The request has three fields. `model` selects the model, here `claude-opus-5-6`. `max_tokens` is set to 16000. `messages` is an array holding the conversation, and in this case it contains one entry with `role: "user"` and the question as a plain string in `content`. The reply arrives in `response.content`, which is an array of content blocks. Check that a block's `type` is `"text"` before reading its `text`.